**Why Claude suggests starting a task**

A user of Claude Desktop on third-party (3P) who asks for something beyond what the current conversation supports may be told so by Claude, along with a suggestion to start a task instead. Claude can't make that switch on its own, because it lacks the tools for launching a Code session or sending off a background agent task. Those tools are left out of Chat, the surface intended for quick questions and drafting.